Suppose an agent must pick up a project in a new session with its context intact, or must carry feedback and decisions from past interactions into a fresh task, or must accumulate a knowledge base gradually. Each need calls for information that survives the end of a conversation. On the Claude API, these three situations are the use cases of the memory tool, which stores persistent files and is available on Claude 4 and later models.